**Q: I maintain code-signing rules for our Macs. Did anything change in how Claude Code is signed?**

Yes. Claude Desktop v4.23118.1 (2026-11-09) changed the certificate that signs Claude Code on macOS to a newer Developer ID certificate. The signing team stayed the same: the new certificate belongs to the same Anthropic team, Team ID Q6L2SF6YDW. What you need to do depends on how your rules are written. A rule that matches the Team ID is unaffected and needs no edit. A rule that pins the certificate itself needs the new certificate added beside the old one, so add to the rule rather than replacing the existing entry.